# How Long Each Step Took: Mintlify's Adoption of Claude

Anthropic's case study of Mintlify, a developer documentation platform, gives durations for most parts of the company's move to Claude. They are arranged here from selection to outcome.

**Selection.** Mintlify evaluated multiple AI providers. It measured resolution rate for its AI documentation assistant and merge rate for its documentation agent, which opens pull requests to fix outdated docs. The case study says Claude consistently outperformed the alternatives on both metrics.

**Same day: Claude Code.** No implementation was required. Engineers installed Claude Code and started using it that day, with a minimal learning curve because it integrates directly into existing development workflows.

**Two weeks: the AI assistant.** The assistant moved from prototype to production in two weeks. Prompt engineering and the design of the context pipeline consumed most of that period, while the Claude API integration itself was straightforward.

**3-4 weeks: the documentation maintenance agent.** The typical figure for this build was 7-8 weeks. According to the case study, the 3-4 weeks reflected the complexity of analyzing codebases and handling git operations rather than any friction with Claude.

**6 hours: one refactor.** An authentication system refactor that had been estimated at 3-4 days of work was finished in 6 hours with Claude Code.

**1-2 weeks: feature delivery afterward.** Time from feature request to deployment dropped from 3-4 weeks to 1-2 weeks, and the case study reported that the team shipped features at 3-4x its previous rate. Customer retention improved by 15%, and prospects specifically cited the AI assistant when choosing Mintlify.